**Q: I'm new to Office add-in manifests. How do I tell Claude for Outlook to use the Entra app we registered? There are a lot of URLs in this file and I don't know which to touch.**

Copy the client ID from your application's Overview page in the Entra admin center. Open the add-in manifest, the XML file you deploy, in a text editor and search for `https://pivot.claude.ai/?m=`. Every URL beginning with that string gets this suffix, placed at the end but still inside the quotation marks:

```
&amp;graph_client_id=YOUR_CLIENT_ID
```

Leave the rest alone. Lines that point to a URL by `resid` need no edit, and neither do the icon or support URLs. Save the file, then upload and deploy it.